Step 2 of the plan-payroll skill in Anthropic's Small Business plugin tries to close a payroll cash gap. Claude invokes the `invoice-chase` skill with the gap amount and the date it lands, both taken from the Step 1 forecast. The result is a ranked list of overdue invoices, each with a drafted reminder. PayPal-issued invoices are queued as PayPal sends, and the rest become mail drafts. Nothing goes out until the owner says send, either per reminder or as a batch the owner names.